Word counts drive the homemade sorter at a garden nursery's online shop. "My lemon tree arrived dead" and "How do I deadhead these roses?" land in the same pile, and the developer keeps adding hand-built features to pull them apart.

This is a known limit. Traditional machine learning classifiers often rely on bag-of-words models (which count words and ignore their order) or simple pattern matching. They often struggle with unstructured data and require extensive feature engineering.

Ticket routing with Claude through the Claude API works from content and context instead of strict ontological structures, that is, rigid fixed schemes of categories. Claude also excels at applying underlying rules when classes are defined by conditions rather than by examples. The developer can state the class as a condition, such as "the plant was damaged when it arrived", and have Claude apply that rule to each message.